The MongoDB (Self-Managed MCP) plugin in the Claude marketplace includes one component named MongoDB, marked "Runs on your computer", and seven skills. The skills are `mongodb-atlas-stream-processing`, `mongodb-connection`, `mongodb-mcp-setup`, `mongodb-natural-language-querying`, `mongodb-query-optimizer`, `mongodb-schema-design` and `mongodb-search-and-ai`. All of these items appear on the plugin's listing under the heading "What's included".